Paying 10 percent more than the global endpoint rate is the cost of geographically limited routing for Claude 4.5 and later models on partner-operated clouds. On Amazon Bedrock, the endpoints carrying that premium are the regional ones. On Claude Models on Google Cloud (Google managed), both multi-region and regional endpoints carry it. Requests sent to the first-party Claude API start from a global default.